`schema_enforcement_failed` is a stop reason that Claude Sonnet 5.6 adds. It can appear in the rare case that a response doesn't match your schema, with either structured outputs or strict tool use (tools marked `strict: true`). When your code sees it, discard the response and retry, with a limit on the number of attempts. On Amazon Bedrock, the mismatch produces an error instead of this stop reason.